Kenji just finished a login screen for a mobile app and moves straight on to push notifications in the same Claude Code session. Claude's first suggestions lean oddly on patterns from the login work, as though the earlier conversation is steering the new design.

When starting a new feature in Claude Code, the rule of thumb is to run `/clear` rather than `/compact`. The `/clear` command removes everything from the context, Claude's working memory, and starts from scratch. That way the previous conversation does not introduce bias into the new work.

`/compact` suits a different case. It summarizes the conversation and keeps a memory of earlier work, which helps when continuing the same feature but would carry the login discussion into Kenji's notification task. Project knowledge that should outlast the reset goes in his CLAUDE.md file.